**Is there a script in desk_agent to rerun the whole latency sweep? I'd like to use exactly the loop the authors used.**

There isn't one: nothing in the desk_agent package of the Claude Cookbooks runs a full sweep across all tasks and settings. What the latency notebook offers is its `run_task()` function, which follows the same rules as the loop the cookbook's authors ran, with one exception in those rules. `run_task()` stops a task once it reaches `TIME_LIMIT`, and the authors' loop had no such limit. So a task that runs long can end differently in the notebook than it would have in the authors' runs.